All of Lindiwe's pilot customers use Okta, so the settings form she wrote for her Claude connector accepts only addresses on Okta domains and rejects anything with a slash after the hostname.

Both rules should go. In Enterprise Managed Auth, on Claude Team and Enterprise plans, an identity provider-issued assertion is a JWT that the customer's identity provider signs under its own issuer URL. These assertions work with Okta today, but a connector developer who accepts them should build for any identity provider. Administrators of each workspace, the customer's tenant in Lindiwe's product, should be able to register their own issuer URL, and the form shouldn't limit it to Okta domains. Issuer URLs can also include a path, so her check against text after the hostname would turn away valid values.